# How to Print Claude's Summarized Thinking in Java

This procedure shows thinking text next to the final answer, using the Claude Java SDK and Claude Opus 5.6.

**Step 1: Request adaptive thinking.** Import `com.anthropic.models.messages.ThinkingConfigAdaptive` and hand the built object to `.thinking(...)`. The params builder has an overload for that exact type, so no wrapper object is needed.

**Step 2: Ask for visible thinking.** The `display` setting governs whether thinking text comes back. On Fable 5/5.1/5.2, Mythos 5/5.1/5.2, Opus 4.7+ and Sonnet 5+ it defaults to omitted, which leaves the thinking text empty. Set it to `ThinkingConfigAdaptive.Display.SUMMARIZED` to receive a summary.

**Step 3: Walk the response.** A message's `content()` holds `ContentBlock` objects, and each block is one variant, such as thinking or text. Loop over them and handle both kinds.

```java
import com.anthropic.models.messages.ContentBlock;
import com.anthropic.models.messages.MessageCreateParams;
import com.anthropic.models.messages.ThinkingConfigAdaptive;

MessageCreateParams params = MessageCreateParams.builder()
    .model("claude-opus-5-6")
    .maxTokens(16000L)
    .thinking(ThinkingConfigAdaptive.builder().display(ThinkingConfigAdaptive.Display.SUMMARIZED).build())
    .addUserMessage("What is 27 * 453?")
    .build();

for (ContentBlock block : client.messages().create(params).content()) {
    block.thinking().ifPresent(t -> System.out.println("[thinking] " + t.thinking()));
    block.text().ifPresent(t -> System.out.println(t.text()));
}
```

Here `client` is an `AnthropicClient`. The loop needs no type check because `block.thinking()` and `block.text()` each return an `Optional<T>`, which is empty when the block is some other variant. The same accessors fit a stream pipeline via `.stream().flatMap(...)`. If you prefer explicit branching, call `isThinking()` and then `asThinking()`, keeping in mind that the `as` method throws when the block is not of that variant.